**A trusted SSH key fails its fingerprint check while troubleshooting Claude Desktop**

A mismatched or unverifiable fingerprint in the output of `ssh -v -S none` calls for two things: no further connection, and removal of the saved key. This arises when you check the keys that `ssh` already trusts after Claude Desktop refuses a host key. Under `Host '<name>' is known`, the output's `Found key in <file>:<line>` line identifies the file. Every file holding host keys needs the key removed, and a file you can't edit is a matter for whoever manages your computer. The removal command is:

```bash
ssh-keygen -R "<name>" -f <file>
```